**Don't all read actions start with `Get` or `List`?**

*My mental model for Claude Platform on AWS is that `aws-external-anthropic:Get*` plus `List*` captures every read. So those two patterns should switch Safety Cases reading on or off, right?*

That model breaks for Safety Cases, the API for reviewing messages flagged by automated safety monitoring. Its actions are `RevealAccountComplianceReviewCases`, `RevealAccountComplianceReviewNotices`, `RevealAccountComplianceReviewItem`, and `RespondToAccountComplianceReviewCase`, and `Get*` and `List*` match none of them.

The gap works in both directions. An `Allow` on those two wildcards grants no Safety Cases access. A `Deny` on them leaves Safety Cases access intact for a principal that gets the actions elsewhere, such as from `AnthropicFullAccess`. Name the four actions in the statement to allow or deny them.